**PKCE, `state` and the loopback listener in Claude Desktop**

PKCE with the `S256` method is one of three elements of Claude Desktop's OAuth sign-in to a managed MCP server, a server that an administrator configures for the organization. The second element is a `state` value. The third is a loopback listener on the user's device, by default at `http://127.0.0.1:53280/callback`, which receives the sign-in. That listener doesn't stay open: Claude Desktop closes it as soon as the sign-in completes or fails.